**Block order and logical page numbers**

Two prompt practices improve PDF results in the Claude Messages API. The first concerns block order: the `document` content block holding the PDF goes before the text. The second concerns logical page numbers, meaning the ones a PDF viewer displays, which are the numbers to use in prompts. In this Python example, `pdf_data` is a base64-encoded PDF:

```python
content = [
    {"type": "document", "source": {"type": "base64", "media_type": "application/pdf", "data": pdf_data}},
    {"type": "text", "text": "Summarize the table on page 4."},
]
```